**Raw inputs for comparing a company with its peers**

Twelve months of daily prices, eight quarters of diluted earnings per share and a current market cap are gathered for each company in the comparison, the subject included. Prices come from `get_prices_from_identifiers` with `periodicity="day"`. Earnings come from `get_financial_line_item_from_identifiers` for `diluted_eps` with `period_type="quarterly"` and `num_periods=8`. The latest capitalization comes from `get_capitalization_from_identifiers` with `capitalization="market_cap"`. These calls belong to the Competitor Analysis phase (Phase 3) of the S&P Global `earnings-preview-single` skill in anthropics/financial-services.